**Setting the smallest unit that Claude can cite**

When a developer wants one list item or one speaker turn to be the finest thing that Claude can point to, the approach is to put each item in its own text block. The Claude API leaves those blocks as they are and does not split them further, even if a block holds several sentences. One block equals one chunk, meaning one minimal citable unit. This behavior of the citations feature belongs to custom content documents, declared with `"type": "content"` in the document's `source`.